`tool_choice` has restricted values when a Claude API request uses extended thinking, the fixed budget set with `budget_tokens`. Setting it to `any` or to a named tool forces tool use, and the API returns a 400 `invalid_request_error`:

```text
Thinking may not be enabled when tool_choice forces tool use.
```

Change `tool_choice` to `auto` or `none` to fix the request.